**Telling clients how an MCP tool behaves without stuffing it into the description**

Priya maintains a Model Context Protocol (MCP) server for her warehouse's inventory system. She has been ending each tool's `description` with phrases like "SAFE, ONLY READS DATA", hoping that client applications will notice.

The MCP specification, version 2026-07-28, has a structured place for this. `ToolAnnotations` is an interface of additional properties that describe a `Tool` to clients, and it is attached through the tool definition's optional `annotations` field:

```json
{
  "name": "count_stock",
  "description": "Returns units on hand for a product",
  "inputSchema": {
    "type": "object",
    "properties": { "sku": { "type": "string" } },
    "required": ["sku"]
  },
  "annotations": { "readOnlyHint": true }
}
```

Priya can keep `description` for explaining what the tool does. Annotations are hints, not guarantees, and clients should never make tool use decisions based on annotations from untrusted servers.